A trainer preparing an AI workshop for local retailers wants to anticipate the first hands that go up, so she can answer them before the hands-on part begins.

Anthropic's experience points to data questions. In its pre-launch survey of 503 small business decision-makers for Claude for Small Business, data security was the most-cited barrier to AI adoption. At every stop of the Claude SMB Tour, questions about data privacy, security and governance came first, such as "Is my data used to train your models?" and "If I connect QuickBooks, what exactly can Claude see?" Lina Ochman, Anthropic's Head of U.S. SMB, wrote on September 10, 2026 that the confusion has a cost: in Anthropic's product data, owners confident enough to connect their tools get far more value, and when there is doubt, adoption stalls.